A project first estimated at 4-8 months was finished in two weeks, according to an Anthropic customer case study. The initial estimate came from the CTO of the enterprise that did the project. That enterprise was a customer of Augment Code and was using Augment's development tool, which is built with Claude on Google Cloud. The result is reported for this single enterprise customer.